# Design note: naming managed MCP entries that govern plugin servers

**Context.** In Claude Desktop on 3P (third-party), our `managedMcpServers` entries set tool approval through `toolPolicy`, a map of tool names to `allow`, `ask` or `blocked`. Several MCP servers come from plugins, and an entry's policy covers a plugin's server when the URL or the name matches. A matched server follows the entry rather than `orgPluginSettings`, even with no `toolPolicy` present. Built-in entries (those with `server`) do this only when they have a `toolPolicy`, and local entries only where they have a `command`.

**Decision 1: use `policy-only` for plugin-only servers.** When a server exists only inside a plugin, its entry sets `transport: "policy-only"`. This also matters because Claude Code runs some plugin servers, and for those an `allow` counts only in a `policy-only` entry or in `orgPluginSettings`. Claude Code managed settings usually win there without `parentSettingsBehavior: merge`, and no policy value stops hooks on those servers or to SSH hosts.

**Decision 2: treat names as permanent.** Renaming an entry that a plugin's server matched by name may detach the `toolPolicy` from that server. In the Admin Console, a permission policy's rules for the server are not carried to the new name and must be typed in again.

**Decision 3: retire names instead of recycling them.** Restoring an entry's former name brings back users' choices and tool permissions, which gives us a rollback for a bad rename. The same behavior is a hazard if the name goes to an unrelated server, because that server can pick up decisions that users made about the earlier one. We keep a list of retired names and never reassign them.